The law-student plugin's `cold-start-interview` skill, part of Anthropic's claude-for-legal repository, describes its purpose by contrast with the setup interviews of the other plugins: "The other cold-starts learn an organization. This one learns you." By its own account, the things it sets out to learn are how the student studies, what the student avoids, and whether the student wants to be pushed or scaffolded.